# What reaches Claude inside a project

A project in the Claude apps groups chats around shared material. Some things in a project reach Claude in every chat and others do not, and knowing which is which decides where information should go.

Two things carry across all chats in a project. The first is project knowledge: documents, text files and code snippets uploaded with the "+" button in the knowledge base, found on the right side of the project's main page. Claude treats these uploads as context in each of the project's chats. The second is project instructions, a written account of how Claude should behave and respond. They are entered through "Set project instructions" and confirmed with "Save instructions," after which every chat in the project uses them.

Two things do not carry across in this way. The name and description typed in when the project is created are not available to Claude, so guidance placed there has no effect on its replies. Context from one chat is also not shared with the project's other chats unless that information is added to the knowledge base. If a Monday chat settles the outline of a report and a Thursday chat needs it, the outline should be uploaded as project knowledge.

Knowledge bases can grow large. On paid Claude plans, when project knowledge approaches the context window limit, Claude switches on RAG (retrieval augmented generation) mode to expand how much the project can hold. The switch happens automatically, without the user enabling anything.